**Do I need separate usage bundles for Claude Code and the Claude apps?**

*I code in Claude Code during the day, use Cowork for other tasks, and chat on my phone in the evening. Does each product keep its own prepaid balance?*

No, there is only one balance. A Claude usage bundle (discounted, pre-purchased usage credits for Pro, Max, Ultra, and Team plans) goes into a single pool. That pool applies across Claude, Claude Desktop, Claude Mobile on both iOS and Android, Claude Code, and Claude Cowork. It also covers third-party products that use your Claude account. Your coding sessions, Cowork tasks, and phone chats all draw from the same credits once you have gone past your plan's included limits.